**Interleaved blocks versus a strict schema**

A response can't both weave citation blocks between passages of text and satisfy strict JSON schema constraints. The Claude API treats a request for the two together as invalid and answers with a 400 error. In practice, a developer who has citations enabled and then adds a response schema meets this error. The schema side of the conflict is JSON outputs, the structured outputs feature set with `output_config.format`.